**Could a backdated event be slipped into the middle of log history that I checked last month?**

No. The Access Transparency transparency log (beta) accepts new entries only by appending them, so an event cannot be inserted into history that you have already verified. Verification against a checkpoint you hold (a signed statement that commits to every entry up to that point) also catches two other problems. It fails if an event committed to the log is later deleted or rewritten there. It fails as well if you are served a different history from the one you were served before. Both checks rely on you keeping the checkpoint from your earlier run.